**When tool definitions grow past about 10,000 tokens**

An agent with many tools on the Claude API can spend a lot of its prompt on their definitions. Once those exceed roughly 10,000 tokens, it tends to be worth holding them back and letting the model look up and load only the tools a task calls for. The tools to hold back are marked `defer_loading`, and the feature that finds and loads them is tool search. It is one case of progressive disclosure, the practice of supplying context only when needed, and its possible cost is an added call or extra tokens later.